**Q: Honestly, I think half our GoHighLevel deals have just been sitting there and everyone's forgotten about them. Does the Sales Pipeline for GoHighLevel plugin for Claude have anything to dig those out?**

That is the job of `find-stuck-deals`, one of the six skills in MakeBox's Sales Pipeline for GoHighLevel plugin. According to its description, the skill finds GoHighLevel deals that have stayed in one stage of the pipeline too long, and it explains what holds each of them. It is meant to be used when someone asks what is stuck, stalled, old or forgotten in the pipeline, so a question about forgotten deals matches its stated purpose.